**How effort is spread across an Agent SDK workshop breakout**

Within roughly the first 10 minutes of a breakout in Anthropic's Agent SDK workshop, the choice of tool categories and sub-agents has usually settled. A participant should therefore not expect component selection to be the main job. The larger effort goes into how the assembled agent is instructed, which the workshop calls prompt tuning and identifies as the real work.